Switching to another model after Claude Fable 5.2 declines a request carries a prompt-cache cost, and the refund for that cost is called fallback credit. The refusal itself has two effects to plan for when it comes before any output. It always uses up rate limit, in every category. The charge is not uniform, though, since billing for such a refusal depends on which refusal category it falls under.